**Lab exercise: a first asynchronous Claude API request in Java**

**Goal.** Send one message with the Anthropic Java SDK's async client and learn where its credential comes from.

**Step 1: provide a credential.** If you have a CLI sign-in or use Workload Identity Federation, `fromEnv()` can find a credential there and you may skip ahead. Otherwise, set `ANTHROPIC_API_KEY` to a Developer API key, or set `ANTHROPIC_AUTH_TOKEN` to an access token such as one issued by federation. No default exists for either. Avoid the `-D` flag for secrets, because other users of the machine might read the command line.

**Step 2: write the call.**

```java
import com.anthropic.client.AnthropicClientAsync;
import com.anthropic.client.okhttp.AnthropicOkHttpClientAsync;
import com.anthropic.models.messages.Message;
import com.anthropic.models.messages.MessageCreateParams;
import com.anthropic.models.messages.Model;
import java.util.concurrent.CompletableFuture;

AnthropicClientAsync client = AnthropicOkHttpClientAsync.fromEnv();

MessageCreateParams params = MessageCreateParams.builder()
    .maxTokens(1024L)
    .addUserMessage("Hello, Claude")
    .model(Model.CLAUDE_OPUS_5_6)
    .build();

CompletableFuture<Message> message = client.messages().create(params);
```

This client supports the options that the synchronous client supports, and most of its methods return futures.

**Step 3: try the other route.** Build a synchronous `AnthropicClient` with `AnthropicOkHttpClient.fromEnv()` in place of the async one, and change the last line to `client.async().messages().create(params)`. The result is still a `CompletableFuture<Message>`.

**Check your understanding.**

1. What happens with no credential from any origin? The Claude API returns a 401 error.
2. `ANTHROPIC_API_KEY` is set, and so is the `anthropic.apiKey` system property. Which is used? The property, which takes precedence over its matching variable. `anthropic.authToken` overrides `ANTHROPIC_AUTH_TOKEN` in the same way.
3. Which builder methods set these values in code? `apiKey()` and `authToken()`.